Rowstore versus columnstore, shard keys and sort keys, reference tables, indexes and projections are among the SingleStore fundamentals and performance topics that a Claude Code user may need. So are MySQL compatibility gaps and SingleStore's architecture, including aggregators, leaves and Helios clusters. The official SingleStore plugin for Claude Code gathers these subjects in a skill named `singlestore-knowledge`.